**Q: "Tripwire test" in anthropic-sdk-typescript: what is it? I assume I can skip it if the compiler already checks my list.**

Your assumption is correct. The repository's `CLAUDE.md` contributor guide says the compiler or type checker can be the tripwire, so a list it already checks against the generated type needs no test.

As the guide defines it, a tripwire test asserts no behavior. It compares a hand-written list with the generated type the list was derived from, and it fails when the spec changes one without the other. Its failure message or comment names the hand-written code to update.

The guide calls tripwires a stopgap. The goal is for the code generator to emit anything that depends on generated output, and each tripwire goes away once it does.